**Third-party cookies and the Zoom Cobrowse SDK**

The Zoom Cobrowse SDK needs third-party cookies to reconnect a session after the page is refreshed. When refresh reconnection doesn't work, the fix is to enable third-party cookies in the browser settings. The `zoom-cobrowse-sdk` skill in the partner-built Zoom plugin (anthropics/knowledge-work-plugins) names three affected scenarios: browser privacy mode, Safari with "Prevent cross-site tracking" enabled, and Chrome with "Block third-party cookies" enabled.